Data that arrives from outside a program can be unexpected or unsafe to use, and using tools raises questions of permission and trust. For that reason a Kotlin developer building a Model Context Protocol (MCP) client is advised to check every external response before relying on it and to treat tool permissions and trust boundaries with care. Both recommendations are part of the security guidance for MCP Kotlin clients.